Owen made a one-page pilot summary with Claude and wants it in front of a buyer at another company today. He considers inviting her to the design by email, but he doesn't know whether she uses Claude at all.

The route that works for any customer is a file: export the one-pager as a PDF and attach it to an ordinary email. Sharing the design directly has two conditions. First, Owen's organization's settings determine whether decks and designs can be shared with people outside it. Second, anyone he invites by email must have a Claude account. Since he can't be sure of either for this buyer, the PDF attachment gets the page to her without depending on those settings or on her having an account.